Three things need to be in place to judge a ticket classification prompt for Claude: a deployment in a test production setting, a prepared set of test cases, and success criteria with thresholds that were fixed in advance. Running the cases and comparing the results to those thresholds shows whether more work remains, as prompts often need testing and optimization. The outcome tells a team whether its ticket routing solution is production ready.